# Support reply: a handoff note that was rejected, then overlooked

Thanks for the request logs from your dispatch agent on the Claude API. There are two separate problems.

**The 400 error.** You appended a `role: "system"` message directly after Claude's own turn. A system message inside the conversation goes after the newest user message, and a user message holding tool results qualifies. When Claude spoke last, hold the instruction until the next user message is in place, then append it. Requests that break the placement rules receive a 400 error.

The feature itself suits your purpose. On a model that accepts system messages, Claude reads such a message as coming from you, the operator, which lets you change instructions while the top-level system prompt remains identical on each request:

```json
{
  "role": "system",
  "content": "The night shift has started. Route new jobs to the north depot."
}
```

**The overlooked note.** Your agent runs on Claude Opus 5.6. That model might ignore a decision or handoff note placed after tool results unless the note opens with a line that introduces it. Add such a line at the top of each note.

Your logs show one more risk: a cleanup step deletes the previous shift's system message. Claude Opus 5.6 has preserved thinking, meaning its earlier reasoning is carried across requests and depends on what preceded it. Deleting or rewording a system message makes the thinking after it invalid. Leave each one where it is for the rest of the conversation, and send another only when something has actually changed. If a reminder should last for just one turn, use a system message that clears itself.